**Q: How is the Detail tab laid out in the cash-flow-snapshot workbook, and what happens if nothing falls in one of the periods?**

The Detail sheet, as specified by the cash-flow-snapshot skill in Anthropic's small-business plugin, groups all transactions by forecast window and sorts them by date within each group. A running net column shows cumulative inflows minus outflows within the window. Each window ends in a subtotal row with total inflows, total outflows and net. Past transactions are greyed out and placed in a separate section at the bottom for reference. All three windows must have rows, so an empty one gets a placeholder row reading "No transactions in this window".